An email address can come back after deletion: a Google service account may be removed and another one created later under the identical address. A Claude API federation rule for Google Cloud needs something the second account cannot inherit, and the numeric unique ID is that thing, because Google never assigns it twice. When configuring Workload Identity Federation, match that ID through the token's `sub` claim in addition to `email`.